**Q: I've just cloned anthropic-sdk-rust and written a test for a helper I changed. Where does it go, and where do I find fakes I can reuse?**

Put it in the folder for its subject. In the repository of the Anthropic SDK for Rust, the hand-written tests are one binary, `tests/helpers.rs`, which has a folder for each subject. Shared fakes and fixtures are in `tests/common`, so look there before writing your own.

The repository's CLAUDE.md allows one exception to the single binary: a test gets a file of its own only if it sets process-wide state. A test that leaves such state alone stays in the `tests/helpers.rs` binary.